**Fiscal.ai data beyond core financials**

The Fiscal.ai server for Claude, listed on the Claude marketplace, is not limited to core financials. It provides three further kinds of data. The first is company-specific KPIs (key performance indicators), the second is revenue segments, and the third is adjusted metrics. These sit alongside the core financial figures that Fiscal.ai makes available within Claude.